**Interview guide: finding out which Claude API traffic can be batched**

Sizing batch processing takes two queries and one conversation. The quantity being estimated is the batch savings ceiling: half (50%) of the spend on standard-tier requests, counting only those whose results no one is waiting for. Confirm first that the application's platform supports batch processing, since an unsupported lever is skipped.

*Prepare before the meeting*

1. Regroup the Claude usage data by `service_tier`. This reveals the traffic that already goes through batch processing, which has no further batch discount to gain. A table grouped by model alone blends the tiers together and cannot support the estimate.
2. Narrow `time_bucket_width`. Finer buckets make scheduled spikes stand out from the steady traffic around them.
3. List each spike and each remaining stream of standard-tier traffic with its share of spend.

*Ask the application's owners*

- What produces this spike, and does it run on a schedule?
- Is anyone waiting for these responses?
- Does the steady traffic include jobs that could finish later?

Their answers are required because usage data shows when requests arrived, and it does not settle whether they could have waited. A regular spike is a candidate until an owner confirms it.

*Compute afterward*

Add up the standard-tier spend that the owners marked as able to wait and halve it. As an illustration, if a nightly tagging job is 24% of the bill and live chat is the remaining 76%, the ceiling is 12% of the bill. The chat traffic contributes nothing, because users are waiting on it.